Before you turn Claude's edits into a pull request, you may want to read them one file at a time. In Claude Desktop's Code tab, a figure like `+12 -1` on the **Changes** card of the session details panel is clickable, and selecting **Changes** leads to the same place. Both routes open the diff view. Be careful when the session runs in the cloud: unpushed changes can be missing from its comparison with the base branch.